`not given` is what goes on the record when a person declines to name an approver, and Claude tells them so rather than supplying a name itself. Before that point there is a single question, "Who should I record as approving this?", raised only if no name has come up in the conversation and placed in the same turn that asks for the yes. These instructions belong to `shared/replies.md`, the reply rules used by every skill of the Claude for Manufacturing plugin.